Every night a language-learning app logs the output of the scripts Claude runs to score vocabulary drills. Since a teammate moved those requests off the old Python-only sandbox, the log table has recorded zero runs, even though Claude's written summaries still contain fresh scores.

The logger filters on a block type that no longer arrives. The legacy version of the Claude API's code execution tool, `code_execution_20250522`, returned `code_execution_result` blocks. From `code_execution_20250825` onward, the API drops those and reports Bash commands as `bash_code_execution_result` and file operations as `text_editor_code_execution_*_result` types. A Bash result looks like this:

```json
{
  "type": "bash_code_execution_tool_result",
  "tool_use_id": "srvtoolu_xyz789",
  "content": {
    "type": "bash_code_execution_result",
    "stdout": "   A  B  C\n0  1  2  3\n1  4  5  6",
    "stderr": "",
    "return_code": 0,
    "content": []
  }
}
```

The fix is to review all code that parses responses and match the new Bash and file operation types.